**Questions and answers about the Saypage plugin**

*Where is Saypage found, and what does it connect to?*
It is listed in the Claude marketplace at claude.com/marketplace/plugins/saypage and can be added to Claude. Its Saypage connector connects to api.saypage.ai, and it comes with skills for Instagram content and marketing.

*Will it reply again to a comment that already has an answer?*
The comment-replies skill skips comments that have already been answered. After fetching the comments on the user's own Instagram posts, it sorts the unanswered ones into groups that include keyword requests, buyers, questions, conversation, criticism and praise, and answers them.

*How does it decide what goes into a week of posting?*
Weekly planning belongs to the content-calendar skill, which considers how many posts the user can really make. For each post, the plan gives the format, the subject, the call to action and the Saypage page or automation behind that call to action. It also covers daily stories.

*Can it show how a keyword funnel is performing?*
The funnel-review skill reviews and optimizes keyword funnels that are already running. Each funnel is traced along a path that starts with a Reel's views and continues through comments, DM (direct message) taps, links sent, page visits and sales. Funnels are also compared with each other.

*Where do the sales figures in a funnel review come from?*
The sales at the end of the path are the ones that the user reports.